**My storage layer reformats messages. Is replayed thinking at risk?**

*We save Claude API conversations to a database, and they come back slightly different: keys reordered, strings trimmed. Do I need byte-for-byte replay?*

For certain differences, no. The preserved-thinking prefix check, which confirms that the conversation before a replayed `thinking` block is unchanged, ignores these:

- string content versus a single text block of the same text
- leading or trailing whitespace of a text block
- whitespace-only text blocks
- JSON key order
- `1` versus `1.0`

These two messages, for example, compare as equal:

```json
{"role": "user", "content": "Hello"}
{"role": "user", "content": [{"type": "text", "text": "Hello"}]}
```

Reordered keys and trimmed text block edges are both covered by the list.